**Q: Every reply from my Claude Code iMessage setup ends with "Sent by Claude". I figure that's hardcoded and I'm stuck with it?**

You aren't stuck with it. The iMessage plugin for Claude Code appends `\nSent by Claude` (a newline followed by the words) to outbound messages by default, and an environment variable controls it. `IMESSAGE_APPEND_SIGNATURE` defaults to `true`; set it to `false` and the signature is disabled. The plugin requires no environment variables to install, so if you never set this one, the default applies and outbound messages carry the signature.